Felix is building an IDE extension that sets up remote Model Context Protocol (MCP) servers. He fetches a server's public description hoping to show its tool list before sign-in, finds none, and suspects that the publisher forgot it.

The omission is intentional. SEP-2127 (created 2026-01-21) leaves primitive definitions, meaning tools, resources and prompts, out of MCP Server Cards, the static documents that describe remote servers. What a server exposes can vary by authenticated user, session, configuration, feature flags and deployment state, and a static document cannot reliably represent that.

Felix should use the card to learn where and how to connect, then list primitives at runtime with the logged-in user's identity:

```
tools/list
resources/list
prompts/list
```

The proposal says there is currently no viable substitute for these standard operations.